**Q: I'm an Enterprise admin and I can't find any Claude for Outlook activity in our audit logs. Did I miss a setting, or is the add-in invisible to us?**

You didn't miss a setting. Claude for Outlook is not included in Enterprise audit logs.

The add-in isn't invisible, though. Enterprise audit logs and the Compliance API are separate features, and their coverage differs. If your Enterprise organization has the Compliance API enabled, Claude for Outlook sessions are included in it. No additional setup is required, and the same Compliance Access Keys you already use for the Compliance API apply to these sessions. The condition is that the Compliance API is enabled for your organization.